**The wrong-account case on Windows**

The wrong-account case is a situation in which Claude Office add-in history on Windows looks lost but is not. It arises when Office is signed into a different account than the one the chats were created under. Since the storage path includes the account, the add-in reads a different folder and the history appears to be gone. Signing back into the original account brings it back on its own, with no copying needed. The export-data guide in the claude-for-msft-365-install plugin calls this case worth checking first, because it needs no recovery at all.